**From threads to coroutines: a lesson that carried over**

A lesson learned on one program can apply to similar code built on a different concurrency model. Claude Sonnet 4.6 first saw shared mutable state, meaning instance variables changed during concurrent work, in a Python web scraper that used threads. A later, separate conversation presented an asyncio API client, `memory_demo/sample_code/api_client_v1.py`, and Claude pointed to `self.error_count` and `self.responses` as shared mutable state there too. A Claude Cookbook tutorial from May 22, 2025 showed this transfer. The link between the two conversations was the pattern saved in `/memories/review.md` through Claude's memory tool.